**Keeping Anthropic's API while dropping the shared credit card**

A two-person team writes morning sea-condition briefings for fishing charters. Their servers, staff permissions and monthly bill all live in Google Cloud, but their AI experiments have been charged to a founder's personal card. They want the Claude API that Anthropic operates, with payment and access handled where everything else is.

Claude Models on Google Cloud (Anthropic managed) divides the work that way. Anthropic runs the Claude API, the team reaches it through a Google Cloud project, and Google Cloud takes care of access and billing. In practice, the purchase is a Google Cloud Marketplace subscription, and the right to call the API is an IAM role granted on the project, such as `roles/claude.user`. Google Cloud has two Claude offerings, so the team should pick the listing whose name ends in "(Anthropic managed)".